A startup with a recipe-tagging service gave one session a small spending limit as a test. The final cost came out at several times that limit, and the developer suspects a bug.

The result matches how dynamic workflows behave on self-hosted Claude Managed Agents. In this beta feature, an agent writes a script that starts many agents, and the server executes it as a workflow run. A session budget isn't a hard cap on such a run. When the session reaches its budget, each running agent finishes its current model request. With many agents active at that moment, a run can spend several times a small budget.

The developer should keep setting the budget and expect an overrun. To shrink it, fewer agents should work at once: lower `workflows.max_live_threads_per_run` and `workflows.max_live_threads` in the settings file, then apply the change.